**Worked example: finding the right sublease with Summary Indexed Documents**

A developer holds three long sublease agreements and wants Claude to answer questions such as which one includes parking rights. The task is to locate the correct agreement, so the developer picks Summary Indexed Documents from the Claude Cookbook guide "Summarization with Claude" (August 7, 2024). It is an advanced approach to Retrieval-Augmented Generation (RAG, retrieving relevant text for a model to answer from), and its unit of retrieval is the document. Large documents and a need for precise retrieval are the conditions under which it particularly improves on traditional RAG.

The guide's Python class is `LegalSummaryIndexedDocuments`. The developer passes a Claude client to its constructor and registers each agreement with `add_document(doc_id: str, content: str)`:

```python
index = LegalSummaryIndexedDocuments(client)
index.add_document("doc1", document1)
index.add_document("doc2", document2)
index.add_document("doc3", document3)
index.generate_summaries()
```

After the three `add_document` calls, `self.documents` is a list of three dicts. After `generate_summaries()`, `self.summaries` is a list of three strings, one per agreement.

Those summaries are not built from the complete agreements. Only a subset of each text is queried and quickly summarized, and the class's prompt does this by inserting `content[:2000]`. The developer then confirms that all the summaries fit within the language model's context window, which the method requires.

Ranking comes next, and it compares the query with the summaries:

```python
ranked = index.rank_documents("Which sublease includes parking rights?", top_k=3)
```

According to the guide, this is a more efficient way of ranking documents for retrieval, and it consumes less context than traditional RAG methods. On specific tasks the method also outperforms other RAG methods, consistently putting the correct document in first place.